**Q: I was planning to use an ordinary relational table for my always-on agent's incoming events, one inbox for each user. Is that reasonable?**

Yes, that matches what Anthropic's guide "Building always-on agents" recommends. It says a relational database works well for the event inbox, the durable list that all event sources write to, with every event appended as a new row. The inbox should track the status of each event, and events can be deduplicated using unique identifiers supplied by the system that sent them. The guide recommends starting with one inbox per user and notes that you can split it further if you need more parallelism.